**`stop_reason: "refusal"` on Claude Fable 5.2**

`stop_reason: "refusal"` marks a Messages API response in which the request was refused. Code that calls Claude Fable 5.2 should handle this value and read `stop_details.category` for the refusal category. A fallback setting is also worth considering:

```text
fallbacks: "default"
```

That option is in beta on the Claude API and on Claude Models on Google Cloud (Anthropic managed).